**Making Claude Desktop use programs already installed on an SSH host**

An administrator who wants Claude Desktop to rely on preinstalled programs on SSH hosts takes on a recurring job: filling every host for every release ahead of the device update, since devices otherwise fail to connect. The setting must be delivered by device management, because local configuration files, bootstrap servers and the Admin Console have no effect on it. Windows administrators should also know that placing it in machine policy hides all per-user policy. The Beta boolean key is `sshHostProgramsPreinstalled` (`codeSurface.sshHostProgramsPreinstalled` in JSON), which v18.19841.1 (2026-12-01) added to the configuration reference after some earlier versions had already been reading it.